**Knowing when it is safe to start polling an MCP task**

Polling too early risks a race: the party that sent a task-augmented request may ask about a task before the receiving side has created it. The experimental tasks feature in the Model Context Protocol's `2025-11-25` specification avoids this by having the receiver announce each task upon creation, which tells the requestor that polling can begin. SEP-1686 (Tasks, created 2025-10-20), the historical record of that design, names the announcement `notifications/tasks/created`. Changes made to the protocol after finalization do not appear in the SEP.